To get a review of an eval suite that points to specific files and task IDs and comes with an offer to fix small problems, a user starts Claude Code inside the eval's repository and pastes a short prompt. That prompt has Claude go through four areas in turn: task design, harness design, metrics hygiene and grader design. It needs one skill installed first, `eval-audit-and-sweep`, and comes from the README of the Code with Claude workshop "Picking the Right Model".